`## Company profile` is, by convention, the first heading in the practice profile of the litigation-legal plugin from Anthropic's claude-for-legal repository. The practice profile is the file `~/.claude/plugins/config/claude-for-legal/litigation-legal/CLAUDE.md`, which holds the house configuration that the plugin's skills read. Users who also run other `-legal` plugins can copy the company profile across to them, which saves entering the same context again.